**We posted a similar role a while back and I still have the old job description somewhere. Will Claude ask about it, or do I need to remember to bring it up?**

Claude should raise it. "Existing JD or template" is one of the fields in the role intake of the job-post-builder skill in Anthropic's Small Business plugin, where JD stands for job description. For that field, Claude asks whether a prior version sits in Google Drive, in M365, or on your Desktop. The question comes in Phase 1, before any research or writing. If you have already said where the file is, Claude is meant to confirm the detail instead of asking again.